**Rolling one prompting trick out to every model**

*If a technique is in Anthropic's official best practices, it's validated for all Claude models, right? I'd like to paste it into every prompt we have.*

Check whether it names a model first. Techniques that name no model apply to current Claude models generally. A technique that does name one should be treated as measured on that model, which is a narrower claim than "works everywhere."

Suppose a technique mentions Claude Sonnet 5.5 and some of your prompts run on Claude Haiku 5.5. Before adding it to the Claude Haiku 5.5 prompts, test it against your own evaluations, meaning the test cases you use to judge output for your application. Let those results decide whether the technique goes into that model's prompts.